**I installed an extension in Claude Desktop yesterday, but it's missing when I open Claude in my browser or on my phone. Did I break something?**

Nothing is broken; that is how desktop extensions behave. A desktop extension runs locally on your computer, and it is available in just two places: Claude Desktop and Claude Code. Claude on the web and Claude on mobile can't use it. If you need a tool in the browser and on your phone, and it is a cloud service you sign into, add it as a remote connector. Remote connectors go through the web and are available on every Claude surface once connected.